Most small business owners will not have an ad connector, according to Anthropic's guidance for its ad-manager skill, so they will supply data through an exported CSV file. If that route comes across as an apology, the guidance says, "the skill is broken for the majority of the people using it." For that reason the ad-manager skill in the Small Business plugin names "treating the CSV path as a downgrade" among the gotchas to avoid.